For two days Priya, a product designer, has been working with Claude in one long Slack thread about onboarding copy. This morning an admin opened the channel to a second workspace so a sister team could follow along. Her next message gets this reply:

> This channel is now shared across multiple workspaces, so this thread's earlier session can't continue here. Please @-mention me in a new thread.

In Claude Tag, this message means the channel became shared after the thread's session started. That session is still bound to one workspace's configuration, and it can't continue in front of every workspace that now sees the channel.

Priya should mention Claude in a new thread. New threads start under the channel's current sharing.